# How to Report Missing Data in a Growth Pulse

In Anthropic's Small Business plugin, the growth-pulse skill writes a report on a business's growth from whatever data is available on a given run. A connector, the link to an outside tool such as HubSpot, may have expired or may never have been set up. The skill's output template tells Claude how to handle those gaps.

**Step 1: Keep errors out of the body.** The report runs from the heading "Growth pulse — <period>" and a one-sentence reading of the growth engine through "The numbers", "What's working", "What isn't" and "Do these three things". A connector error must never surface in the middle of that brief.

**Step 2: Drop headings that have nothing under them.** Any part with no data is omitted, and an empty header is never printed.

**Step 3: Account for what disappeared.** A missing source must never silently remove part of the report without a word.

**Step 4: Name each unavailable source once, at the bottom.** The template's final element is an appendix of sources unavailable that run, included if there are any.

**Step 5: Say what would fix each gap.** The remedy depends on the cause. A connector whose authorization has expired needs reconnecting, while a source that is not connected can be supplied as an exported campaign CSV. The template's sample line covers both cases:

```
Sources unavailable this run: HubSpot (auth expired — reconnect and funnel
conversion returns), Google Ads (not connected here — export the campaign CSV).
```

The HubSpot entry also tells the owner what comes back after the fix, namely funnel conversion.